**Who can hold a spoken conversation with Claude Code**

Subscribers on Pro, Max, Ultra, or Team can try talking to Claude Code aloud, with the caveat that the capability is still a public beta. It is not limited to the Code tab of the Claude Desktop app: someone working in a cloud session at claude.ai/code may find the control there too, and clicking it opens a call in that session. In both places the feature is the voice call, and the control to look for is labeled **Talk to Claude**.